An investor relations officer wants to show the board how the company's shares have done against rivals whose stocks trade at very different prices. Raw prices on one axis would be hard to compare. The competitor indexed performance chart in the report template of S&P Global's earnings-preview-beta skill rebases every line to 100 at the start, so each line shows relative movement.

The styling separates the company being previewed, called the subject company, from the rest. Its line is solid and thick (`borderWidth: 3`), while competitors get thinner dashed lines (`borderWidth: 1.5` with `borderDash`). This visual hierarchy makes the subject company immediately identifiable. The `createCompPerfChart` helper applies it from an `isSubject` flag:

```js
borderWidth: ds.isSubject ? 3 : 1.5,
borderDash: ds.isSubject ? [] : [4, 2],
```